# Pull Request Description: Fix Method Names in the Session Service

**Summary.** Our system on Claude Managed Agents (beta) has a Go service that manages sessions and a Python process that acts as the self-hosted worker. The first draft guessed several SDK names by analogy with other resources. This change replaces the guesses.

**Session resources (Go).** The draft assumed a creation method like `Sessions.New`. Session resources are attached with `add` instead, and no `create` exists for them. The Go service now calls `client.Beta.Sessions.Resources.Add`; the Python and TypeScript equivalent is `client.beta.sessions.resources.add`.

**Event streams (Go).** Python and TypeScript name the streaming method `stream`, so the draft wrote `Stream`. The Go SDK calls it `StreamEvents` at both levels:

```go
client.Beta.Sessions.Events.StreamEvents         // session events
client.Beta.Sessions.Threads.Events.StreamEvents // session thread events
```

**Worker class (Python).** The class for a self-hosted worker is `EnvironmentWorker`, and the process now imports it from its Python module:

```python
from anthropic.lib.environments import EnvironmentWorker
```

A reviewer asked whether `client.beta.environments.work.worker(...)` gives a different kind of worker. It does not. That call is a factory, and what it returns is the same `EnvironmentWorker` class, so either route is acceptable. It sits under `environments.work` next to the client methods `poller`, `stats` and `stop`.

**For later ports.** If the worker moves to another language, the location of the class changes. TypeScript provides `EnvironmentWorker` from `@anthropic-ai/sdk/helpers/beta/environments`, and Go provides it from `anthropic-sdk-go/v2/lib/environments`.